A fintech startup exports transcripts of sessions that ran on its engineers' laptops. One enormous session fails partway with HTTP 400, and the exporter files it under "bad parameters" with every other 400.

This failure needs its own branch. The Claude Compliance API local session messages endpoint, `GET /v1/compliance/apps/sessions/local/{session_id}/messages`, can report that a page of a very large session is too large to read. No other endpoint returns this error. Its type, `invalid_request_error`, is the same as for other 400s, so the distinguishing field is `error.details.error_code`. In plain Python, given the HTTP `status` and parsed JSON `body`:

```python
details = body["error"].get("details") or {}
too_large = (
    status == 400
    and details.get("error_code") == "transcript_page_read_limit_exceeded"
)
```

Matching on the message text is fragile, since the wording might change. Once identified, the request should not be resent unchanged.